**Why two sessions on one repo can have different skills**

Two Claude Managed Agents sessions (beta `managed-agents-2026-04-01`) can mount the same GitHub repository and end up with different skill sets. That happens when they check out branches whose root `.claude/skills/` directories differ, because each agent gets the skills on the branch its session checked out. On Anthropic-hosted `anthropic_cloud` environments, the only ones where repository skills are discovered, discovery tracks the checked-out ref. That ref is set by the `checkout` field of the `github_repository` resource.